**Two starting points for Claude on Google Cloud**

A Google Cloud project can reach Claude in two ways, and the first task differs between them. In Claude Models on Google Cloud (Anthropic managed), Anthropic operates the Claude API. In Claude Models on Google Cloud (Google managed), Google operates Claude models as part of Agent Platform, which belongs to Google Cloud.

Onboarding to the Anthropic managed offering opens with account setup, and the first request comes after that. This offering comes with a new Anthropic organization for the project. Its entry in the Google Cloud console is the option labeled **Anthropic managed**, and it is administered in the Claude Console at `platform.claude.com`, which a developer opens from the Google Cloud console. Requests travel to `claude.googleapis.com`, and their URLs include the workspace ID.

The Google managed path opens with installing an SDK and then moves to the first request. No Anthropic organization is involved. Claude models appear in Model Garden, the Google Cloud console serves as the management console, and the service to enable on the project is the Agent Platform API, `aiplatform.googleapis.com`.

These opening steps describe order rather than exclusive needs. Both offerings use the Anthropic SDK for the developer's language, so a team that begins with account setup on the Anthropic managed side still has an SDK client available. Client names there contain `GoogleCloud`, while client names on the Google managed side contain `Vertex`. In the Go SDK, both words are written entirely in lowercase. Either offering accepts Google Cloud credentials, including Application Default Credentials.